`workspace_human_review_disabled` accompanies a 400 error from Claude Managed Agents. It is the usual response to creating a session, or sending one a message, in a workspace that has Anthropic Human Review (Anthropic's review of automated safety findings) off and can't run sessions. The error isn't guaranteed: some workspaces accept the request, and the session then fails when it runs. Using a workspace with Anthropic Human Review on avoids these limits.